**Q: I think I can skip the reviewer service once my openshell-policy setup is in production, since proposals are off anyway. Is that right?**

Yes, the reviewer is optional there. In the `openshell-policy` quickstart in anthropics/claude-quickstarts, the reviewer is the service that answers proposals, the network rules that a blocked agent asks for in its NVIDIA OpenShell sandbox. In the Run (production) phase it only answers "no".

Leaving it out does change the behavior. Without the reviewer, a proposal waits unanswered, because the OpenShell gateway is set never to approve by itself. With the reviewer running, the agent is told no at once, and the circuit breaker works.